**Decision Guide: Does the Common Room Connector for Claude Cover the Task?**

These questions match common sales needs against what Common Room states on its listing in the Claude marketplace.

**Is the goal to find companies that the team does not yet have?** The connector builds prospect lists of net-new companies. Industry, size, tech stack and location are the criteria that it offers for such a list.

**Is the goal to see what the team has been doing?** Reporting on team activity is a listed capability, and the connector can link that activity to pipeline.

**Does it matter where the answers come from?** Common Room claims that each result rests on real context, real prioritization and real revenue opportunity. It says these are drawn directly from the user's CRM (customer relationship management) fields, scores, enrichment and signals, "so you always know what's actually happening in your accounts." This is the vendor's claim about its own product.

**Does the work involve objects or segments?** The connector lists 14 tools, every one prefixed `commonroom_`. Three refer to objects and two to segments:

```
commonroom_list_objects
commonroom_create_object
commonroom_update_object
commonroom_create_segment
commonroom_update_segment
```

**Are there tools named for a catalog or for feedback?** The tool list includes one of each, `commonroom_get_catalog` and `commonroom_submit_feedback`. Together with the five object and segment tools, they make up half of the 14.